`.addConfig(...)` on the `BetaManagedAgentsAgentToolset20260401Params` builder configures one tool of the agent toolset in Claude Managed Agents (beta). It is repeatable, so a Java program calls it once for each tool that it wants to adjust. Two calls with `enabled(false)` switch off web fetch and web search in the Anthropic Java SDK:

```java
BetaManagedAgentsAgentToolset20260401Params.builder()
    .addConfig(BetaManagedAgentsWebFetchToolConfigParams.builder().enabled(false).build())
    .addConfig(BetaManagedAgentsWebSearchToolConfigParams.builder().enabled(false).build())
    .build();
```

Set `enabled` to true on these tools only when the job as described needs the web.